At a regional publishing house, operations director Amara keeps getting requests from the editorial team to hook Claude up to their task tracker. She hesitates, because she doesn't want every department to receive it at once, and she isn't ready to switch on everything the hookup can do.

Anthropic's Claude changelog entry "Control connector access with custom roles," aimed at IT and admins on Enterprise accounts, addresses both worries. It states: "You can now roll out a connector to the team that needs it, and limit it to the tools you're comfortable with." This works because custom roles on Enterprise plans cover connectors, which link Claude to other apps. In Organization settings > Roles, an admin chooses per role which connectors are available and which individual tools members can use. Amara's admin can give the editors' role the connector with only the approved tools allowed.